# From settings file to `setting_sources` value (Python Agent SDK)

Settings that a team shares under version control live in `.claude/settings.json`, and the Python Agent SDK refers to that file as `"project"`. A user's global settings sit in `~/.claude/settings.json`, which the SDK calls `"user"`. The third file, `.claude/settings.local.json`, holds local project settings and becomes gitignored when Claude Code saves a setting there; its name is `"local"`. Those three strings make up the `SettingSource` type, and they are what `ClaudeAgentOptions` takes in its `setting_sources` list.